Treblle, a plugin for Claude, includes two listed components. The first shares the plugin's name, Treblle, and is marked as running on the user's computer. The second is called api-discovery, and it checks Treblle for APIs and endpoints that already exist before new ones are built.